**Do I owe the API a `tool_result` for the advisor call, like I do for my own tools?**

No. The advisor tool (beta) runs server-side: Anthropic executes the advisor model that your executor model consults. In `response.content`, an advisor call is a `server_tool_use` block named `advisor`, whereas calls to your tools are `tool_use` blocks. Your loop returns `tool_result` blocks only for the `tool_use` ones. The `server_tool_use` block is useful for tracking whether a consult has happened, which decides whether to send a reminder. In Python:

```python
advisor_called = advisor_called or any(
    block.type == "server_tool_use" and block.name == "advisor"
    for block in response.content
)
results = [
    {
        "type": "tool_result",
        "tool_use_id": block.id,
        "content": "Replace with your tool output.",
    }
    for block in response.content
    if block.type == "tool_use"
]
```

Initialize `advisor_called` to `False` before the loop.